# Design note: one Claude Messages body for Microsoft Foundry and Google Cloud (Google managed)

**Goal.** Our scripts call Claude Opus 5.5 through the Claude Messages API on two platforms, Microsoft Foundry and the Google-managed route on Google Cloud. We want one shared JSON body and a small per-platform addition.

**Shared part.** Anthropic's example requests for the two platforms have six body fields in common: `max_tokens`, `messages`, `stream`, `system`, `thinking` and `tools`. The `system` value is an array of text blocks, and `thinking` is set to the `adaptive` type.

```json
{
  "max_tokens": 1024,
  "messages": [{"content": "Hello, world", "role": "user"}],
  "stream": false,
  "system": [{"text": "Today's date is 2024-06-01.", "type": "text"}],
  "thinking": {"type": "adaptive"},
  "tools": [
    {
      "input_schema": {
        "type": "object",
        "properties": {
          "location": {
            "description": "The city and state, e.g. San Francisco, CA",
            "type": "string"
          }
        },
        "required": ["location"]
      },
      "name": "name"
    }
  ]
}
```

Tool definitions need no per-platform handling. Each one has a `name` plus an `input_schema` of type `object`, which lists described, typed `properties` and a `required` array.

**Platform part.** Each platform adds one body field.

- Foundry adds `"model": "claude-opus-5-5"`. This is the plain ID, unlike Amazon Bedrock's `anthropic.claude-opus-5-5`. The API version goes in the `anthropic-version` header.
- Google managed adds `"anthropic_version": "2026-10-21"`, spelled with an underscore, and sends no version header. The model is named in the URL.

**Time limit.** The shared body sets `"stream": false`. Both of Anthropic's non-streaming curl examples use `--max-time 600`, and our wrappers keep that flag.